At more than 80% memory use on a device, Office begins monitoring how much memory add-ins consume. Office apps other than Excel have separate processes from it, but they draw on the same CPU and memory. For this reason, when a job takes Claude for M365 through more than one Office app, tell it to complete its work in the current app before starting in another.